A tier step-down on the Claude API moves a workload to the next cheaper model, and it has an entry condition. Effort is swept on the current model first, and only when `low` passes the project's eval does the workload drop a tier. The drop is one tier, and every later move is a single notch checked against the eval. Once no cheaper tier exists, the model-selection lever is exhausted, and the right report says so plainly instead of inventing another step.